While tidying a bike-repair advice bot, a developer is tempted to delete a dated string from the Python SDK call because nothing else in the codebase refers to it:

```python
response = client.beta.messages.create(
    model="claude-opus-5-6",
    max_tokens=4096,
    output_config={"effort": "high"},
    messages=messages,
    betas=["mid-conversation-output-config-2026-07-01"],
)
```

The string should stay. It is a beta header, the mechanism that gives access to experimental features and new model capabilities before they become part of the standard Claude API. This one enables per-message effort, which lets a `system` message with empty `content` set a new `output_config.effort` for later turns on supported models such as Claude Opus 5.6. The bot's `messages` list contains such a message. Without the header, the request fails with a 400 error, `messages.N.output_config: Extra inputs are not permitted`, where `N` is that message's index.